An open-source maintainer named Tomás wants three helpers for his project: one to look over pull requests, one to write tests, and one to check work against the project's rules. He wonders whether all three need the same instructions.

They share a core structure, but `system-prompt-design.md` in Anthropic's plugin-dev toolkit for Claude Code plugins gives separate system prompt templates by agent type. Pattern 1, Analysis Agents, is for agents that analyze code, PRs or documentation, which fits his pull request reviewer. Pattern 2, Generation Agents, covers agents that create code, tests or documentation, so the test writer starts there. Pattern 3, Validation Agents, is for agents that validate, check or verify, and matches the rule checker.

Each template comes with its own process, quality standards, output format and edge cases, along with bracketed placeholders such as `[domain]` that Tomás replaces with his project's details.